**Matching one model under all its names**

The same model can be requested through an alias like `opus`, through a dated ID, through a provider ID such as one from Amazon Bedrock, or with `[1m]` appended. A Claude Code hook doesn't have to list each variant, because Claude Code resolves the target to its canonical name and disregards the `[1m]` suffix before comparing. Writing `claude-opus-5` once catches any request that resolves to Opus 5. This rule governs the matcher of PreModelSwitch hooks (v2.1.251 or later), which run before a requested switch.